**Only the new laptops can't go faster**

Gustavo joined an architecture firm's software group this week. On the same office network, his colleagues get quick Claude Code replies on the Anthropic API, but when he runs `/fast` he sees "Fast mode unavailable due to network connectivity issues".

Fast mode makes supported models up to 2.5x faster at a higher cost per token, and Claude Code checks the organization's availability before offering it. The message means that check failed, for example because the network blocks `api.anthropic.com`. Gustavo's requests run at standard speed.

Caching can explain why his colleagues are unaffected. A check that succeeded in the past keeps working from its cached result, so a blocked check mostly affects new installations like his.

To restore fast mode, the firm can allowlist direct egress to `api.anthropic.com`, or Gustavo can set `CLAUDE_CODE_SKIP_FAST_MODE_NETWORK_ERRORS=1`.